# Glossary: Claude Platform beta terms from November and December 2026

**File checks.** A feature of Inference hooks, in beta for Claude Enterprise organizations as of December 4, 2026. The organization's AI security server allows or denies a file that a member uploads on claude.ai, and it decides before the file is stored. The feature applies to some uploaded files, not all of them.

**`is_coordinated`.** A field that the Compliance API's project endpoints set to `true` for projects in the new projects experience. Coverage of these projects began on November 30, 2026, in beta for Claude Enterprise organizations.

**`chan_`.** The prefix on the IDs of those projects. The remote session endpoints return their sessions, and the `project_ids[]` filter on the remote session list narrows results to the projects named. The filter accepts no other kind of project ID.

**Enterprise Frontier Safeguards (EFS).** Zero Data Retention (ZDR) for eligible organizations using Claude's most capable models, under which Anthropic does not retain prompts and responses. Its beta began on November 23, 2026, on three platforms: Claude Platform, Claude Platform on AWS, and Claude Models on Google Cloud (Anthropic managed).

**Sealed Safety Data.** The encrypted copies of prompts and responses that EFS sends to a bucket in the customer's own cloud account. When Anthropic stores this data, as it does for a workspace on Anthropic-managed storage, the workspace is outside EFS.

**`external_storage.failed` and `external_storage.recovered`.** Event types added to the beta organization webhooks on November 23, 2026. The first reports that a customer-owned storage bucket failed Anthropic's daily check, and the second reports that it passed again.